**Keeping a token-protected catalog refreshing unattended**

Luis, a solo consultant, hosts his own plugin catalog behind short-lived tokens. His workaround is pasting a new token into a configuration file every morning so that Claude Code can refresh the catalog.

A `headersHelper` command on the marketplace's `url` source replaces that chore. On v2.1.238 or later, Claude Code runs the command and sends the JSON object it prints as HTTP headers. When the command is declared in user settings, a `--settings` file, or a managed settings file on the machine, Claude Code runs it without asking, including during a background marketplace refresh.

Luis adds `headersHelper` to the `url` source of his `extraKnownMarketplaces` entry in user settings, giving an absolute path such as `/opt/bin/mint-registry-token.sh`. The marketplace URL must start with `https://`, or the command doesn't run.